**"What token do I actually hand over?"**

*Total beginner with OIDC. We have a nightly GitHub Actions workflow, an app on Google Cloud and an Okta service application. Everyone says "present your JWT" to the Claude API, but which JWT?*

With Workload Identity Federation, each workload presents a signed token from the identity provider it already uses, so your three cases have three answers:

- **GitHub Actions:** the CI workflow presents the Actions OIDC token.
- **Google Cloud:** the app presents a Google-signed identity token, which it gets from the metadata server.
- **Okta:** the service application uses the client-credentials flow.

Anthropic verifies that JWT against the issuer and federation rule you configured in the Claude Console. It then returns a short-lived access token that acts as a service account in your organization.